`suggestedSubTransactionMatches` is a field embedded in TRES `erpInvoices` results, as the `tres-invoice-bill-matching` skill (TRES Finance plugin for Claude Code) describes the GraphQL schema. The skill uses it as the ranked list of candidate payments for an invoice. `erpBills` does not expose the field, so for bills Claude fetches only the bill metadata and proceeds to the fallback search.

```graphql
suggestedSubTransactionMatches {
  id score confidenceTier
  subTransaction {
    id amount fiatValue
    asset { symbol identifier }
    tx { identifier timestamp platform }
  }
}
```